# How the Claude Science desktop app's sandbox appears to EDR tools

The standalone Claude Science desktop app has closed, and Claude Science is now in Claude. Access to the app ended on December 16, 2026 (January 8, 2027 for Enterprise). This passage is reference material about the old app for endpoint teams.

The desktop app runs analysis code inside a local sandbox on the member's computer. Endpoint detection and response (EDR) tools, the security software that monitors activity on a device, get a different picture of that sandbox on each operating system.

**macOS** is the simplest case. Sandboxed analysis processes run as ordinary child processes, and host-level EDR tools can see them.

**Windows** relies on the AppContainer, the operating system's built-in app isolation. The analysis processes run inside it under the member's own account. A sandbox launcher that ships inside the app starts them, and neither WSL nor Hyper-V is involved.

**Linux** places the sandboxed processes in a separate PID (process ID) namespace with an isolated process view. As a result, host-level EDR won't see them as ordinary children of the app.

| Operating system | How analysis processes run |
| - | - |
| macOS | Ordinary child processes, visible to host-level EDR |
| Windows | In an AppContainer, under the member's account |
| Linux | In a separate PID namespace, not seen as ordinary children of the app |

A monitoring rule that follows the app's child processes therefore matches how the app behaves on a Mac, but the same assumption fails on a Linux workstation.